# Web search and web fetch: one tool locates, the other reads

Claude Platform offers two tools for working with the live web. Web search finds candidate pages. Web fetch retrieves the full content of a specific webpage or PDF. Web fetch can open only URLs that have already appeared in the conversation, and earlier web search results count as such an appearance, so the two tools fit together naturally.

**A named document with no link.** Suppose a Messages API request to `claude-opus-5-6` has both tools enabled, and the user writes, "read the README from the anthropics/anthropic-sdk-python repository." The message identifies a document but supplies no address. Claude runs a web search to locate the page and then fetches the result.

**An open-ended topic.** A request such as "find recent articles about quantum computing and analyze the most relevant one in detail" names no document at all. With both tools available and citations enabled on web fetch, Claude proceeds in four stages:

1. It searches for relevant articles.
2. It picks out the most promising results.
3. It retrieves their complete text with web fetch.
4. It writes a detailed analysis with citations.

**Where configuration lives.** In the Messages API, web fetch becomes available when a `web_fetch` tool is added to the request's `tools`. That tool definition also holds the settings, including `max_uses`, domain lists, `citations` and `max_content_tokens`.

**What the reading step costs.** On the Claude API, web fetch has no fee of its own. The fetched content that enters the conversation context is billed at standard token costs, so the expense of stage 3 depends on how much text comes back.